Selecting **Organization** on the Data retention page of the Claude Console doesn't always bring up the **Encryption keys** section. If it is still absent, there are two explanations to separate. One is personal: the signed-in user's role doesn't include that section. The other is organization-wide: customer-managed encryption keys (CMEK) haven't been turned on. For the second explanation, the party that enables CMEK is the organization's Anthropic account team.